**Turned on tracing for our Claude calls last night and the spans carry no message text at all. Is my exporter stripping it?**

Check the content mode before the exporter. The Anthropic SDK decides what goes into each OpenTelemetry span (the record of one request) through an option called the content mode, and its default value is `metadata_only`, which leaves prompts and responses out. Switch the mode to `content` to have them recorded. From the shell:

```bash
export ANTHROPIC_OPEN_TELEMETRY_TRACES_CONTENT_MODE=content
```

Or set `traces.content_mode` in code, shown here in Python:

```python
from anthropic import Anthropic

client = Anthropic(open_telemetry={"traces": {"content_mode": "content"}})
```

If your client already receives an `open_telemetry` argument, use the code form, because that argument overrides the environment variables as a whole. Each span's content is limited to 0.75 MB by default.